**Making, finding and editing organization workspaces in Python**

A new workspace comes from a POST to /v1/organizations/workspaces, and a GET on that path lists workspaces as `SyncPage[BetaWorkspace]`. For one workspace, the path is /v1/organizations/workspaces/{workspace_id}, where GET reads it and POST edits it. The creating, reading and editing requests all give back `BetaWorkspace`. The Anthropic Python SDK names them `create`, `list`, `retrieve` and `update` and groups them in the beta namespace under `client.beta.organization.workspaces`.

```python
# client: an Anthropic Python SDK client; params: request parameters
workspace = client.beta.organization.workspaces.create(**params)
page = client.beta.organization.workspaces.list()
```